**Our S3 buckets normally live in a central storage account. Does that work for Managed Agents files?**

For the Files API (in preview) on self-hosted Claude Managed Agents on Kubernetes, create the bucket in the same AWS account as your server's identity, not in a separate account. Keep it private, dedicated, and free of rules that delete, archive, or lock objects.

Grant the server's workload identity permission to get, put, delete, and list objects, and to abort multipart uploads. Then name the store in the server values file:

```yaml
server:
  config:
    files:
      store: {backend: s3, s3: {bucket: <bucket>, region: <region>}}
```

An S3 store takes both the bucket and its region. Add 1 GiB of memory in the same `server` block before you apply the change.